**Decision guide: ending a link between your Claude account and an app**

After you sign in to a third-party app with your Claude account (a beta feature), several actions can loosen the tie. Each does one job, so choose by goal.

**To stop the app from checking your Claude details again, unlink it.** This applies to apps with ongoing access to your name and email address. Go to Settings > Account, or Settings > Profile in the Claude Console, and find "External apps you signed in to with Claude." Open the menu beside the app, select "Unlink," and click "Unlink" to confirm. Your account and data with the app remain, and you stay logged in to it.

**To stop Claude from using the app, disconnect it from Claude.** Disconnecting neither unlinks the app nor deletes your account with it.

**To close your account with the app, contact its team.** What deletion does depends on the app. Your Claude account is unaffected.

**To end your session in the app, log out there.** Logging out of Claude doesn't log you out of the app.

**To delete your Claude account, prepare first.** An app you signed up for with Claude may have no other way to let you in, so add another login, such as a password, in each one beforehand. Don't rely on Anthropic to tell the apps about the deletion; your accounts with them stay open. Creating a new Claude account isn't a dependable way back in either. It gets a new ID, and an app may treat you as a new user.

Goals can combine: someone who wants Claude to stop using an app and the app to stop checking their details must both disconnect and unlink.